**Comparison: proposals and reactions in `tres-request-skill-update`**

The TRES Finance plugin for Claude Code accepts more than problem reports through its feedback skill, `tres-request-skill-update`. Proposals and reactions each have their own follow-up questions, headline prefix and category tag, the last two of which go to the TRES MCP tool `save_ai_conversation_feedback`.

| Category | What Claude is told to ask | Prefix | Tag |
|---|---|---|---|
| Feature request | The problem it would solve, how the user handles it today, the ideal experience, how often the need comes up | `[Feature]` | `"feature"` |
| Improvement | The same four questions as a feature request | `[Improvement]` | `"improvement"` |
| New skill idea | The workflow or task to automate, who on the team would use it and how often, a concrete example of use, the data source needed (TRES MCP, external API, local files) | `[New Skill]` | `"new-skill"` |
| Positive feedback | What specifically worked well, any pleasant surprise, a workflow or use case where it shined, what would make it even better | `[Praise]` | `"praise"` |
| General feedback | The part of the experience the user is reacting to, anything confusing or unclear, what would have made it better | `[Feedback]` | `"general"` |

General feedback is the case where the two labels use different words, with `[Feedback]` in the headline and `"general"` among the tags. The two problem categories complete the set: bug reports take `[Bug]` and `"bug"`, and MCP issues take `[MCP Issue]` and `"mcp-issue"`.

Two rules hold whatever the category. The `headline` is a concise summary no longer than 80 characters. The `tags` array always contains `"plugin-feedback"` next to the category tag, and it gains the skill name when that is applicable.